`sandbox_egress_restricted` is an error code that the Claude API's Update Service Account endpoint (`POST /v1/organizations/service_accounts/{service_account_id}`) can return. It comes with HTTP status 403, and the code appears in the response body as the value of `error.details.error_code`. The endpoint can also return the general HTTP errors that any Claude API method may produce.